**Q: Every time my poller hits the Compliance API, new entries show up in the feed it's reading. Am I causing those myself?**

Yes. Each Compliance API request automatically generates a logging activity of type `compliance_api_accessed`, so calls to `GET /v1/compliance/activities` add entries of their own. To leave them out of the results, use the `exclude_activity_types[]` query parameter, or name only the types you want with `activity_types[]`. The two parameters cannot be combined.

```
GET /v1/compliance/activities?exclude_activity_types[]=compliance_api_accessed
```

A second type also relates to use of this API: `compliance_review_case_responded` records a customer's response closing a review case through the Compliance API.